**Following an MCP Inspector load test while it runs**

You can watch a command-line MCP Inspector load test without disturbing the summary on stdout, because its periodic status lines use stderr only. A typical one reads:

```
[load 12.0s] 1234 calls (1230 ok, 4 failed), 102.3/s, p50 12.1 / p99 40.2 ms
```

The call counts are running totals, while the rate and the p50 and p99 of successful calls describe the most recent interval. A `warm-up` prefix marks the warm-up phase, and `stage N` marks a stage of a stepped run. To silence the lines pass `--quiet`, and to change their spacing in seconds use `--load-progress`.